**`SameSite` cookies and session resets in Claude connector sign-up**

`SameSite` is an attribute of your session cookie that can affect sign-up from your connector, a Sign in with Claude beta feature. If Claude's request is gone when the person returns to your server and the cookie is `SameSite=Strict`, change it to `SameSite=Lax`. A session reset can cause the same symptom: if your server resets the session at login, carry Claude's request over to the new session.